**Q: Can I read survey answers from the Compliance API activity feed, or at least count responses?**

You can't read the answers there, and a raw count may run high. The activity `claude_survey_response_submitted`, returned by `GET /v1/compliance/activities`, records that a member submitted a response to an in-app survey run by their organization, but the record omits the response content.

On counting, a retried submission can produce more than one record for the same response, so the number of these activities can exceed the number of responses. The answers themselves are in the CSV file of responses that an organization admin can download, an action recorded as `claude_survey_responses_exported`.